**What goes inside a test-tracking file**

A developer of a gym membership API wants Claude to record test status across sessions but is unsure what shape the record should take. Her first attempt, a checklist with ticks, can't distinguish a broken test from one nobody has begun.

Anthropic's example state file, `tests.json`, holds a `tests` array. Each object has an `id`, a `name` and a `status` of `passing`, `failing` or `not_started`. Summary counts sit beside the array:

```json
{
  "tests": [
    { "id": 1, "name": "authentication_flow", "status": "passing" },
    { "id": 2, "name": "user_management", "status": "failing" },
    { "id": 3, "name": "api_endpoints", "status": "not_started" }
  ],
  "total": 200,
  "passing": 150,
  "failing": 25,
  "not_started": 25
}
```

This is an example layout for a file in the project, and JSON makes its schema explicit to Claude. She swaps in her own test names, such as class bookings, and keeps the three statuses.